**Questions from a Claude Team plan member about limit resets**

*A five-hour reset has appeared in my account. What is it?*
It is a limit reset, which is an occasional offer for eligible Claude plans. Each reset shows its type (five-hour reset, weekly reset or Fable limit reset), and the type determines which usage is restored when you use it.

*What will this one give me?*
Your five-hour session limit goes back to full, and it does so right away.

*Will I get these regularly?*
Limit resets are given occasionally, and only to eligible plans, so they aren't something to build a work schedule around.

*Can I save it for later?*
Only until it expires. The offer lists a day and time, and a reset that is still unused at that point expires. To see the date for a reset that has an expiry, open Settings > Usage.

*Our whole team has run into a shared limit. Will my reset get us moving again?*
No. On some Team plans, the team's combined usage is subject to shared daily and weekly limits. A limit reset doesn't clear either of them. Your five-hour reset refills your five-hour session limit, while a shared daily or weekly limit that the team has reached remains in effect.